Closing out a Zoom Virtual Agent integration involves two actions, ending the session and detaching the event handlers. Together they form the last of the seven lifecycle steps listed in the virtual-agent skill of the Zoom plugin, a partner-built Claude plugin in anthropics/knowledge-work-plugins. The name that the skill gives for ending the session is `endChat`.